**Reference: the CIM outline in cim-builder**

Anthropic's cim-builder skill (Investment Banking plugin, anthropics/financial-services repository) uses a standard eight-part table of contents for a Confidential Information Memorandum (CIM), the document it drafts for sell-side M&A processes.

| Part | Title | Pages |
|---|---|---|
| I | Executive Summary | 2-3 |
| II | Company Overview | 3-5 |
| III | Industry Overview | 3-5 |
| IV | Growth Opportunities | 2-3 |
| V | Customers & Sales | 3-5 |
| VI | Operations | 2-3 |
| VII | Financial Overview | 5-8 |
| VIII | Appendix | none given |

The whole CIM should run 40-60 pages. The skill reasons that this is enough detail to inform first-round bids, yet not so long that buyers won't read it.

**Part I** has four items: a company overview saying what the company does and why it wins, 5-7 investment highlights (the key selling points), a financial summary, and a transaction overview giving what is being sold and the indicative timeline. The financial summary shows headline revenue, EBITDA (earnings before interest, taxes, depreciation and amortization), growth and margins.

**Part II** describes the history and founding story, the mission and value proposition, products and services, the business model and revenue streams, and key differentiators and competitive advantages.

**Part III** turns to the market. It covers market size and growth dynamics as TAM/SAM/SOM (total addressable, serviceable addressable and serviceable obtainable market), key trends and tailwinds, the competitive landscape, the regulatory environment and barriers to entry.